**Q: My meeting notes mention a task from last quarter. Will the `/pre-meeting` doc show it as finished?**

Only if the CRM says so. In the `/pre-meeting` skill of Anthropic's Claude for Financial Advisors plugin, the Since We Last Met section lists notable correspondence and the open action items from the last meeting, each with its assignee and status. The skill instructs Claude to mark the status "unknown — pending CRM" unless the CRM's own task list confirms that the item is done. It also tells Claude never to infer "done" from meeting notes that don't report completion, so a task that merely appears in the notes is not treated as closed.